A developer inherits the agent server of a museum audio-guide startup from a colleague who left. It runs on Docker Compose. The settings file says the session review feature is off, yet the feature is still being served, and he can't tell which configuration the server obeys.

On Docker Compose deployments of self-hosted Claude Managed Agents, the `.env` file can win over the settings file. A `CMA_RISK_DETECTION__SERVE` line in `.env` overrides the `serve` setting under `risk_detection`, so `serve: false` in the file doesn't decide the outcome while that line exists.

To turn off risk detection on the server, he keeps `serve: false` under `risk_detection`, deletes the `CMA_RISK_DETECTION__SERVE` line from `.env`, and follows the Docker Compose restart step. Before doing so, he should have any paused agents that are still wanted resumed, since the console can't resume them afterward.